A contractor joins a garden layout planner project and tries `inference_geo: "global"` on one Messages API call to `claude-sonnet-5-5`. It fails with a 400 error, while calls that name no location work and report `"us"` in their usage data.

Two workspace-level data residency settings on Claude Platform explain the behavior. `default_inference_geo` supplies the geography for model inference whenever a request omits `inference_geo`, and here it is `"us"`. `allowed_inference_geos` lists the geographies that the workspace may use. The default must be one of them, and a request can override it only with another allowed value. This workspace allows just `"us"`, so naming `"global"` is rejected.

The contractor can leave the parameter out and take the default. Otherwise `"global"` must first be added to the allowed geos, through the Claude Console or the Admin API.